Plans tend to reach one head of people only after approval, when it is too late to point out that nobody on staff has the needed skills. He wants staffing questions raised inside the decision document itself.

In Anthropic's claude-cookbooks repository, the chief of staff agent example has a `strategic-brief` command that does this with a section called Talent Perspective. The command tells Claude to produce it via `recruiter`, a subagent, which is a helper agent with its own specialty. Four topics are listed:

```markdown
## Talent Perspective (via recruiter)
- Team capabilities required
- Hiring implications
- Retention considerations
- Competitive talent landscape
```

The list covers the capabilities that the team would need, what the plan means for hiring, what it means for keeping current staff, and the competition for talent. This section sits after the Financial Analysis and before the Strategic Recommendation, so his concerns appear ahead of the action plan.